Confirming that an entire Claude API response is well-typed before using it takes an explicit step in the Anthropic C# SDK, since the default is to throw only when a mismatched property is accessed. For a message already in hand, add one line after the call (`parameters` is a `MessageCreateParams`):

```csharp
var message = await client.Messages.Create(parameters);
message.Validate();
```

Configuration achieves the same upfront check. Use `client.WithOptions(options => options with { ResponseValidation = true })` for one method call, or `AnthropicClient client = new() { ResponseValidation = true };` for the client. The names to remember are the `Validate` method and the `ResponseValidation` option.